"Retrieval augmented generation" is a Claude Cookbook guide that Anthropic published on July 2, 2024. It demonstrates how to build a RAG system with Claude and then optimize it. RAG, short for Retrieval Augmented Generation, lets Claude draw on a knowledge base when answering domain-specific questions. The example knowledge base throughout the guide is the Claude Documentation.